With `display: "titles"`, the `thinking` blocks in a streamed Claude Messages API response hold thinking titles, which are beta status lines, in place of a summary. That difference in content doesn't alter how the blocks are handled afterward. They work as any `thinking` block does, the usual rules for sending thinking blocks back apply to them, and they return to the API exactly as received.